A nonprofit's operations manager is reshuffling phone service between spaces: the new fundraising room needs a plan for calls, and the old training room should lose its plan. Her volunteer developer asks which requests to send.

The Zoom Phone API has one operation for each direction on a Zoom Room:

```
POST   /phone/rooms/{roomId}/calling_plans
DELETE /phone/rooms/{roomId}/calling_plans/{type}
```

The POST, operation ID `assignCallingPlanToRoom`, assigns calling plans to a Zoom Room, so it goes to the fundraising room's `{roomId}`. The DELETE, operation ID `unassignCallingPlanFromRoom`, removes a calling plan from a Zoom Room and needs a second path value, `{type}`. The room parameter is spelled `{type}`, while the equivalent path for users spells it `{planType}`. Both requests use the base URL `https://api.zoom.us/v2`, per the Zoom plugin's Phone reference in anthropics/knowledge-work-plugins.